**Can I just commit `terraform.tfstate` to our repo? For the Anthropic provider it's only resource IDs, as far as I know.**

It holds more than IDs. When the Anthropic Terraform provider (`anthropics/anthropic`, in beta) manages Claude Managed Agents resources, the state file records your agents' system prompts, the content of memories and any inline skill files, all in plain text. Anyone able to read the state can read those. Keep it in a backend that is encrypted and access-controlled.

Secrets are handled separately: they belong in write-only arguments, which you can recognize because their names end in `_wo`. Write-only secrets need Terraform 1.11 or later. The file you should commit is `.terraform.lock.hcl`.